Every month, a people operations specialist at a game studio exports a spreadsheet of employees, builds a staffing summary, and pastes it into the leadership channel. The export is out of date within days, and he would like to skip it.

The people-report skill in Anthropic's human-resources plugin, from the knowledge-work-plugins repository, changes its behavior when connectors are available. If an HRIS (human resources information system, written `~~HRIS` in the skill) is connected, the skill tells Claude to pull live employee data, namely headcount, tenure, department, and level, and to generate reports without needing a CSV upload. If a chat tool (`~~chat`) is connected, it tells Claude to offer to share the report summary in a relevant channel. Each behavior depends on its own connector. Without the HRIS connected, he uploads a CSV or describes his data when he runs `/people-report`.